A public library's renewal agent has started extending the wrong loans, and the systems librarian wants it locked out of the circulation tools immediately. The agent runs in a self-hosted Claude Managed Agents deployment, and Keycloak issues its tokens for the MCP server in return for workload authorization grants, which the deployment signs.

In this setup, each agent and subagent has its own Keycloak user, so the cutoff happens on those users. The deployment's operator names the users, and the Keycloak administrator disables each of them.

The librarian should still expect a short tail of access. A token that Keycloak issued before the change can work for 5 more minutes. The exception is an MCP server that introspects the token each time. A server that introspects tokens uses a second client in the realm, with **Client authentication** on and **Standard Token Exchange** off.